A Claude Code user who wants Claude to read the context of a Miro board, set up a new board, produce diagrams, docs or tables, or convert a design into code needs a link between the two tools. That link is the Miro plugin in the Claude plugin marketplace. It gives Claude Code a direct connection to the user's boards, and the listing presents that access as secure.